**I pushed a new Claude Desktop version to our Macs while people had the app open, and now some of them see "Claude keeps crashing". Should they hit Reload?**

No. Have them click **Restart Claude** rather than **Reload**. On macOS, Claude Desktop on third-party (3P) can put up the **Claude keeps crashing** screen when a new version gets installed while the app is still running, and **Restart Claude** reopens the app on the new version. The screen also suggests a reinstall or a **Disable Hardware Acceleration** step, but hold off on both for now. Try those only if the crash screen returns after the restart.